Logging what is left to do, and later how many requests worked or failed, takes only the batch object that polling already fetches. For the Claude API's asynchronous Message Batches API in the Anthropic Python SDK, the remaining work is `batch.request_counts.processing`. Totals for an ended batch come from `batch.request_counts.succeeded` and `batch.request_counts.errored`.

```python
import time

while True:
    batch = client.messages.batches.retrieve(message_batch.id)
    if batch.processing_status == "ended":
        break
    print(f"processing: {batch.request_counts.processing}")
    time.sleep(60)

print(f"Succeeded: {batch.request_counts.succeeded}")
print(f"Errored: {batch.request_counts.errored}")
```